Claude Managed Agents is only partly within reach of a Claude Platform IP allowlist (beta). The list of trusted IP ranges is checked on requests to five endpoints: Agents, Sessions, Environments, Vaults, and Memory stores, whether the caller uses an API key or a Workload Identity Federation token. The agents themselves aren't covered, and no networking in the Claude Managed Agents runtime is affected by the list.